**How an organization reads transcripts of Claude's Slack sessions**

An organization that wants to read the transcript of a session Claude ran in Slack needs a route other than the admin pages, which do not show individual messages. Anthropic keeps a transcript for each session of Claude Tag, its product for Claude in Slack channels, and those transcripts are readable through the Compliance API. Being on the Enterprise plan is one requirement. Having the Compliance API enabled is the other, and both must hold.